The quoting bot at a print shop returns `invalid_tool_input` now and then. Its developer assumes the paper-pricing tool received bad arguments and spends an afternoon tightening that tool's validation, to no effect.

The bot uses programmatic tool calling, in which Claude writes code that calls custom tools from a code execution container (`code_execution_20260120` or later). In this setup, `invalid_tool_input` means invalid parameters were passed to the code execution tool itself. The value is found in the `error_code` field on the `code_execution_tool_result` error block inside the response content.

That location separates it from `invalid_request_error` on `tool_choice`, which arrives as an HTTP 400 error response. The developer should inspect `code_execution_tool_result` blocks for `error_code`, log what appears there, and consult the code execution tool's error documentation for how to resolve it.